**`alert-coverage.md`**

`alert-coverage.md` is the file in which the `oncall-setup` skill of Anthropic's oncall-kit repository has Claude write its alert-coverage report, a set of proposed changes to alerting rules based on mined incidents. It sits at the root of the repository and stays there permanently. Proposals and decisions made after later incidents are appended to the same file, so proposals the team has declined are not proposed again.